**Circle Skills plugin: only skills, no connection to any outside service, right?**

That's mistaken. Alongside its skills, the Circle Skills plugin in the Claude marketplace on claude.com includes a connection named "Circle". Under "What's included", the listing shows this entry as connecting to api.circle.com. The plugin therefore bundles two kinds of component: the Circle connection to api.circle.com, and skills for stablecoin work such as bridge-stablecoin and fund-agent-wallet. The listing also describes the plugin as including Circle's MCP server for real-time SDK and documentation guidance.